**Bug triage: three reports against a Claude for commerce shopping agent**

These tickets concern a fork of the shopping agent, the customer-facing agent in the open-source Claude for commerce blueprint. All three describe intended behavior.

**Report 1: "A valid product ID pasted from last week's chat can't be added to the cart."**
A cart write accepts a product ID only if a catalog or order tool returned it in the current session. Existing in the catalog is not enough. A catalog search that returns the item in this session makes the ID eligible.

**Report 2: "The agent won't state our return window."**
Products, prices, availability and store terms are stated only from tool results in the conversation. Order, delivery, return and policy answers come from the business's own order and policy systems. The agent reaches them through one backend interface, which the developer implements over catalog, cart, preferences, order, policy and fulfillment services. Check that your implementation returns the return terms from your policy service.

**Report 3: "The customer said 'buy it' and no order was created."**
The backend interface has no method for placing an order or moving money. The agent fills the cart and stages a summary, and the customer confirms that summary in your app, where your checkout takes over. With a hosted checkout, your back end returns the URL and the host renders it. The URL does not pass through the model, so verify the hand-off in the host.

A related limit applies to the blueprint's merchant agent for store operators: it only stages changes, which apply after a person approves them outside the conversation.